The month-end-prep skill in Anthropic's small-business plugin gives Claude a specific duplicate test for Xero ledgers. Claude scans bills and invoices rather than bank lines and looks for pairs with the same contact and the same total, within 5 days, where both are unpaid or one was already paid inside the window. The skill singles out the "paid-once-about-to-be-paid-twice" case as the costly one.